**Values accepted by `model` in the Claude Security GitHub Action**

`model`, an input of the Claude Security GitHub Action, accepts an alias or a full model name. On a cloud provider it needs the full name, or an alias whose full name is given by `default_opus_model` or `default_sonnet_model`. The chosen model must support auto mode. Build the value only from text that people with write access choose. The action does not read `ANTHROPIC_MODEL` from `env:`.

```yaml
        with:
          use_bedrock: "true"
          model: opus
          default_sonnet_model: us.anthropic.claude-sonnet-5
          default_opus_model: us.anthropic.claude-opus-4-8
```